A pottery-supply shop runs everything on one machine with Docker Compose. Its developer gave Claude access to a new kiln-parts lookup server by adding the name to one configuration file, and every call to it now ends with `no route for host` in the log.

Two files have to agree in a Docker Compose install of an MCP tunnel for Claude Enterprise. The `servers` list in `config/tunnel-client.yaml` holds the names, and `config/mcp-proxy.yaml` holds the routes. Each name under `servers` needs a route, and the proxy logs `no route for host` when one is missing.

To repair it, go through every name under `servers`, add a route to `config/mcp-proxy.yaml` for each that lacks one, and then apply the change. Commands for this install run in its deployment directory. The connector URL's subdomain must match the route as well.